**Got my response back with `display: "updates"` on. What do I do with `response.content` in Python?**

Walk through the blocks and branch on `block.type`:

```python
for block in response.content:
    match block.type:
        case "thinking" if block.thinking:
            print(f"Update: {block.thinking}")
        case "tool_use":
            print(f"Tool call: {block.name}")
        case "text":
            print(block.text)
```

The guard `if block.thinking` passes over empty reasoning blocks, so only progress updates (the short notes written between tool calls) get printed. The `tool_use` branch names the tool being called. The `text` branch covers answers, plus any brief remark that a model such as Claude Opus 5.5 writes as text in place of an update. This assumes a Messages API request through `client.beta.messages.create` with `thinking={"type": "adaptive", "display": "updates"}` and the `thinking-display-updates-2026-08-18` beta, since the setting is in beta.